**Can a Claude for Manufacturing skill just push to our BI dashboard if we really want that?**

A skill cannot decide that by itself. The command-center guidance of the Claude for Manufacturing plugin (`shared/command-center.md`) says that where a write path into a plant's SharePoint or BI dashboard is ever genuinely wanted, "that is a `custom-connector` conversation with an approval gate on the write — not an assumption a skill makes on its own."

Two conditions follow from that. The write path is raised separately, as a `custom-connector` conversation, and the write itself sits behind an approval gate, so it has to be approved before it happens. Without that arrangement, the plugin produces the page content and a person pastes it into the plant's dashboard.